**A finance analyst asks about the Claude cost endpoint**

These answers concern `GET /v1/organizations/analytics/cost`, part of the Usage and Cost Analytics API, which is in beta.

*A row says `"amount": "41280.000000"` and `"list_amount": "51600.000000"`. Did we spend forty-one thousand dollars?*

No. Both figures are cents, written as decimal strings with six places after the point. They equal $412.80 after discounts and $516.00 at list prices. Credits have not been subtracted from `amount`.

*Can I slice cost the way engineering slices tokens?*

Yes. Every filter, dimension, and time bucket accepted by `/v1/organizations/analytics/usage` is accepted here too.

*How do I get the largest items first?*

That is the default: rows are ranked by `amount`. Set `order_by` to `list_amount` for a list-price ranking or to `time` for chronological buckets. Those three values are the full set for this endpoint.

*The `requests` column went blank. Is data missing?*

Look at the grouping. Once `group_by[]=cost_type` or `group_by[]=token_type` is present, the rows represent slices of cost, and `requests` is `null` throughout the response.

*We hold a Priority Tier commitment. Where is its fee?*

It is billed separately and is not part of this data. Requests served under the commitment show up on the usage endpoint as `service_tier: "priority"`, and their token cost is zero in both `amount` and `list_amount`.

*So priority traffic never produces a charge here?*

Web search on those requests does, at the standard rate. Requests that exceed the committed capacity also do, because they are served and priced at the standard tier.